# The Legal Builder Hub Plugin: Purpose and Trust Model

The Legal Builder Hub plugin (`legal-builder-hub`), part of Anthropic's claude-for-legal repository on GitHub, is where users find and install community legal skills. It browses GitHub registries such as lpm-skills, installs and updates the skills that a user selects, and surfaces related community skills inside the user's other legal plugins. The plugin's README describes it as "the app store" and names its audience as everyone who uses the other legal plugins.

A community skill, once installed, runs with the user's own access to client data, matter files and the team's playbook. For that reason the hub treats each install and each update as a trust decision. It relies on four layers of defense: an allowlist controlled by an administrator, display of the raw source in place of a summary, heuristic scans, and human approval every time. The README states that none of the four is sufficient on its own.

Before installation, every community skill is presented raw, scanned for prompt-injection patterns, and evaluated against the Legal Skill Design Framework. These steps help with finding and evaluating, and the decision about what to trust stays with the user.

Two commands show the finding and evaluating halves of that work. `/legal-builder-hub:related-skills-surfacer` suggests related community skills based on what the user has been doing, and it runs either on direct invocation or through a hook after a task. `/legal-builder-hub:skills-qa [skill]` evaluates a skill against the Legal Skill Design Framework before it is installed. That evaluation covers the skill's design, its failure modes and its trust surface, and it includes a heuristic scan for prompt injection.